**Summing `list_cost` over threads for a cost chart**

*I've built plenty of cost dashboards, and I normally roll totals up from the smallest unit. For Claude Managed Agents that means adding each thread's `list_cost`, correct?*

No, read the session's own `usage.list_cost`, which is the authoritative figure. It gives the session's cumulative consumption at public list rates, as a whole number of cents in a string (`"187"` with currency `USD` is $1.87).

Every session thread does have a `usage` object carrying `list_cost` and `active_seconds`, but a rollup won't match exactly, for two reasons. Thread figures leave out the session's running-time cost, and each one is rounded independently. Use them to compare threads, and chart the session figure as the total. Managed Agents is in beta and needs the header `managed-agents-2026-04-01`.